Scientific Problem Selection is a skill in the Life Sciences Marketplace for Claude Code, the GitHub repository anthropics/life-sciences. The README describes it as a systematic framework for scientific problem selection and strategic research decisions. It is based on Fischbach & Walsh's methodology from Cell (2024). Its plugin ID is `scientific-problem-selection@life-sciences`, and once the marketplace is added it installs with:

```bash
/plugin install scientific-problem-selection@life-sciences
```